Workload Identity Federation (WIF) determines both the identity and the scope of Claude API calls made by a workload. The identity is a service account: a named identity in your organization that isn't a person. The scope is one workspace. WIF suits code in CI or on a server or cluster with an identity provider, and an organization admin configures it in the Claude Console.